**No compliance scopes show up when I create a key at admin.claude.com. What am I missing?**

The Compliance API switch needs to be on. In the centralized management parent organization console (beta on Enterprise plans), it sits above the keys on the API keys page. Turn it on first, then create the key.

The switch has a wide reach. It turns the Compliance API on or off for every child organization under the parent, with no per-organization choice on this page. Turning it on also starts compliance event logging for every one of those organizations. Turning it off affects keys you already have: while it's off, existing API keys can't use compliance scopes such as `read:compliance_activities`.